**Why a token script runs again on every connection**

An identity administrator tells Rosa that her laptop requests far more tokens than expected. She traces them to the script that supplies credentials for an internal service she uses from Claude Code, and she had assumed its result was remembered.

That script is a `headersHelper`, a command that generates headers for a Model Context Protocol (MCP) server. Claude Code runs it fresh on each connection, both at session start and on reconnect. For project and local-scope servers, it runs once Claude Code's trust rule for those servers allows it.

Claude Code doesn't cache the helper's result, so any token reuse is the script's responsibility. To cut the requests, Rosa changes her script to save the token it obtains, print the saved one while it is still valid, and fetch a new one only after it expires.